**So I'm wiring up federation rules for my organization in a Rust tool, and I'd like to add, edit and eventually get rid of them. What does Anthropic's SDK give me?**

Adding and editing are covered, and for getting rid of a rule you have `archive`, because there is no delete method. In the Anthropic Rust SDK (anthropic-sdk-rust), the beta group `client.beta().organization().federation().rules()` has five methods:

- `create(RuleCreateParams)` sends `POST /v1/organizations/federation_rules`.
- `list(RuleListParams)` sends `GET /v1/organizations/federation_rules`.
- `retrieve(RuleRetrieveParams)` sends `GET /v1/organizations/federation_rules/{federation_rule_id}`.
- `update(RuleUpdateParams)` sends `POST /v1/organizations/federation_rules/{federation_rule_id}`.
- `archive(RuleArchiveParams)` sends `POST /v1/organizations/federation_rules/{federation_rule_id}/archive`.

When awaited, `list` produces `Page<BetaFederationRule>`. The remaining four methods, including `archive`, each produce a single `BetaFederationRule`.